Long transcripts from a garden-planning agent are tiring to read in a narrow terminal, so a developer began sketching a small HTML page that would call the API with his key pasted in.

The `ant` CLI already offers a browser view of a Claude Managed Agents session:

```sh
ant beta:sessions connect sesn_011CZkZAtmR3yMPDzynEDxu7 --web
```

With `--web`, the command serves the Console's session viewer from a local server on `127.0.0.1`, prints the URL, and opens the browser. Adding `--no-browser` skips the automatic opening. The page talks only to the local `ant` process, and that process makes the API calls, so credentials never leave the CLI.

The server runs until he presses Ctrl+C. The URL works once, within two minutes; reloading that tab is fine, but opening the viewer elsewhere means running the command again.